From 64% to an average of 99% was the change Nicole Judson reported in the share of Miro's influencer content that went live within 48 hours. The lower figure came from the Canvas 2025 event, and the higher one covered three Canvas 2026 events. Miro's Influencer Marketing Manager said that review had to be fast enough to meet the 48-hour window, and she called the tool implemented before the 2026 result central to that speed. That tool was Claude Cowork.